It is late on a Friday, and Marguerite, a systems administrator at an architecture firm, has a terminal open and no wish to start a coding project. She only wants to check one person's record in the firm's Anthropic organization, quickly, from the shell.

A single curl command against the Claude API's Get User endpoint does the job. Get User returns one organization member identified by user ID. She puts the ID in `USER_ID` and her API key in `ANTHROPIC_API_KEY`, then runs:

```bash
curl https://api.anthropic.com/v1/organizations/users/$USER_ID \
    -H 'anthropic-version: 2026-10-21' \
    -H "Authorization: Bearer $ANTHROPIC_API_KEY"
```

The key travels in the `Authorization` header as a Bearer token, meaning the word `Bearer` followed by the key. The double quotes around that header let the shell substitute the variable. The `anthropic-version` header, set here to `2026-10-21`, is optional for this endpoint.